# Speaker notes: introducing CMEK to Claude Enterprise administrators

**Slide 1, "What we are turning on."** Define the term first. Customer-managed encryption keys (CMEK) put a key from our own key management service (KMS) over the data keys that Anthropic uses to encrypt stored data.

**Slide 2, "One organization, one key."** On Claude Enterprise the key protects the whole organization, and the organization can have only one key. Anyone who has used Claude Platform may expect to think in workspaces, because a key protects a workspace there. Tell them that model does not carry over.

**Slide 3, "Marking the key as ours."** The key has to carry our Anthropic organization ID, which is what ties it to our organization. The KMS determines where the ID goes: a key policy condition, a label, or a tag. The setup page for our KMS shows the place. Should a sister organization on Claude Enterprise or Claude Platform share the key, it carries both organizations' IDs.

**Slide 4, "The check."** Clicking **Add** triggers Anthropic's check, and a key missing the organization ID fails it. Outside Claude Enterprise the button is called **Verify**. If someone asks about Claude Platform on AWS, explain that its key policy names the AWS account in place of the organization ID.

**Slide 5, "What stays as it is."** Expect a question about old conversations. Our key protects only data written after it takes effect. Chats, files, and sessions from before that point are not re-encrypted and remain under Anthropic's key.